Some contract clauses leave it open which party ends up with the intellectual property, and some use wording that may not accomplish what the drafter said was intended. Such subjective allocation calls are meant to go to a lawyer. Claude is told not to pick a reading silently; it is to mark the clause for attorney review and lay out the considerations on each side. This rule is the decision posture of ip-clause-review, the skill for reviewing IP clauses in the ip-legal plugin of Anthropic's claude-for-legal repository.